# How to Set Up Anthropic's Engineering Plugin and Run a First Standup

These steps install the engineering plugin from the anthropics/knowledge-work-plugins repository, personalize it and produce a standup update.

**1. Install it.** Add the marketplace first, then install the plugin from it:

```bash
claude plugin marketplace add anthropics/knowledge-work-plugins
claude plugin install engineering@knowledge-work-plugins
```

**2. Personalize it.** Create a local settings file at `engineering/.claude/settings.local.json`. The example file looks like this:

```json
{
  "name": "Your Name",
  "title": "Software Engineer",
  "team": "Your Team",
  "company": "Your Company",
  "techStack": ["Python", "TypeScript", "PostgreSQL", "AWS"],
  "defaultBranch": "main",
  "deployProcess": "canary"
}
```

If you skip this step, the plugin asks for the same information interactively.

**3. Connect tools if you want them.** MCP integrations link the plugin to outside systems in six categories. Source control covers tools such as GitHub and GitLab, and project trackers include Linear, Jira and Asana. Datadog and New Relic are the monitoring examples, PagerDuty and Opsgenie the incident management examples, Slack and Teams the chat examples, and Notion and Confluence the knowledge base examples. These names are only examples; the plugin's CONNECTORS.md holds the full list of supported integrations.

**4. Run the standup command.**

```
/standup
```

The command generates a standup update from your recent activity, meaning commits, PRs, tickets and chat. With tools connected, it pulls your recent commits, PR activity and ticket updates. Without them, you describe what you worked on and the plugin formats it into the update.